An AI model may give information that is no longer current. It may handle one subject in depth and another thinly. It may carry over from its training data an idea of what is "normal" or "default," and it may be unable to say where something it knows originated. In the AI Capabilities and Limitations course at Claude Academy, these four characteristic knowledge failures are called, in order, staleness, uneven coverage, inherited bias, and source amnesia.